The caching chart and the effort chart for DeepResearch Bench II in Anthropic's guidance on cost and intelligence draw on runs from October 22, 2026, rather than the November 3 runs that supply the reported scores. Those October runs covered Claude Fable 5.1, Claude Opus 5.5, and Claude Sonnet 5.5 at the same effort levels as in November. To build the caching chart, Anthropic re-priced the runs' requests with every input token at the uncached rate. The cache breakpoints were set by the evaluation harness.